**The `skills` field on Amazon Bedrock**

`skills` is an optional array in the beta Create Agent endpoint (`POST /anthropic/v1/agents`) for Claude Managed Agents on Amazon Bedrock. It lists the folders of skills available to the agent, up to 20. An entry has one of two types: `sandbox_path`, a folder in the session's sandbox, or `s3_mount`, an S3 folder. For either type, the session's agent must have the `read` tool enabled.

```json
{"skills": [{"type": "sandbox_path", "path": "/opt/skills"}]}
```